Permit approval, equipment lead time and customer access can each shift when a job starts and how long it runs. A schedule that lists no such dependencies amounts to a promise the business owner cannot keep, warns Anthropic's Small Business plugin. For that reason its proposal-builder skill wants the start window and duration given together with whatever would move them, in the part of the proposal headed "Timeline".